**Q: When Claude Code leaves a git worktree, does it delete it? I've got commits in there that I haven't pushed.**

Not necessarily. The `ExitWorktree` tool exits a worktree session, keeps or removes the worktree, and returns to the original directory, so both outcomes are possible. In Manual mode on Claude Code v2.1.327 or later, it asks before removing a worktree that has unpushed commits or files that `git status` lists. With unpushed commits, check that you meet both conditions, the mode and the version, if you are counting on that prompt. `ExitWorktree` is not available to subagents that already run in their own working directory, such as those using `isolation: worktree`.